**Opening every download to find a "Confidential" stamp**

A furniture designer's IT developer plans to download each document that staff upload to Claude and parse it for the classification applied in Microsoft's tools.

Those classifications are Microsoft Purview Information Protection sensitivity labels (MIP labels), and the Compliance API already reports them. It covers Word, Excel, PowerPoint and PDF files that members upload to a chat or project, in a field named `purview_sensitivity_labels`. Anthropic reads the labels from the file, so Microsoft Purview needs no setup.

The feature is in beta for Claude Enterprise organizations and has nothing to turn on. Some organizations don't get labels, such as those on a HIPAA-ready Enterprise plan or with zero data retention. Some content that reaches Claude only as text also has none, for example Word and PowerPoint files in a project on claude.ai.